A "summary-first" learning style and a "maximum pushback" Socratic setting pull against each other in a law student's study profile. If an edit would create that kind of internal inconsistency, Claude is instructed to point out the tension. Claude is likewise directed to handle a single change at a time instead of going back through the full setup interview. Both instructions come from the `/law-student:customize` skill in Anthropic's claude-for-legal GitHub repository.